A research memo, a formatted report, a financial model, a document: each is a finished deliverable that someone can pick up and use. Success has two parts, because the output must be what the user expected and must also arrive in the form that was needed. Work of this kind is the ideal task for Claude Cowork, and moving users from chatting to creating is what an organization's enablement program for it should aim at.